Harvey and Solve Intelligence are the legal AI assistant MCP connectors that Anthropic lists for Claude. Harvey brings its legal intelligence into Claude, supporting general legal inquiries, analysis over Vault projects, and research questions for select knowledge sources. Solve Intelligence connects Claude to patent and non-patent literature, legal texts, SEP technical standards and the open web, for prior-art search, claim mapping and patent drafting.